Switching from Claude Opus 4.7 to Claude Opus 5.6 changes the percentage charged for reading cached prompt tokens, from 10% of the base input price to 5%. Claude Opus 5.5, Claude Sonnet 5.6 and Claude Sonnet 5.5 are also at 5%. A lower rate of 2.5% applies to Claude Fable 5.2, Claude Fable 5.1, Claude Mythos 5.2 and Claude Mythos 5.1. Ten percent is the rate apart from those eight exceptions, so prompt caching reads have no single figure that holds for every Claude model.